**When sending the deck PDF as is works, and where it stops**

For a first attempt at analyzing a presentation with the Claude API, handing over the PDF itself is a strong starting point, and in some use cases nothing performs better. The method has two drawbacks to check. One is a cap on the pages that a single request may include. The other appears in retrieval-augmented generation (RAG), where putting multimodal PDFs into embeddings can cause problems. This assessment comes from the Claude Cookbook recipe published March 3, 2024 under the title "Working with charts, graphs, and slide decks", whose examples run on `claude-sonnet-5-5`.